The clinical-trial-protocol-skill, in Anthropic's life-sciences repository, writes the protocol text into markdown waypoint files, the saved outputs kept in its `waypoints/` directory. Step 2 writes protocol sections 1-6 to `02_protocol_foundation.md`. Step 3 writes sections 7-8 to `03_protocol_intervention.md`. Step 4 writes sections 9-12 to `04_protocol_operations.md`, and it is also in Step 4 that the complete protocol is concatenated into `02_protocol_draft.md`.